# What happens to credits and limit resets when a Claude plan is cancelled

An account on a paid Claude plan can hold usage credits, monthly API credits, and unused limit resets. Cancellation treats each of them differently.

**Usage credits** are credits that the subscriber purchased. Cancelling a Pro, Max, or Ultra subscription does not return that money. The balance stays on the account after the plan ends, although it can be spent only while a paid plan is active.

**Monthly API credits** are included with the Max, Ultra, and Team plans. Because they come with the plan and nobody purchased them, they cannot be refunded. They expire at the end of each billing cycle. When a subscriber cancels one of these plans or receives a refund for it, new monthly credits stop arriving. Credits that the subscriber already has remain usable until they expire.

**Limit resets** that remain unused should be used before the Pro, Max, or Ultra plan ends. Anthropic can't guarantee that they will be available to someone who later resubscribes.

| Item | Outcome after cancelling |
|---|---|
| Purchased usage credits | Not refunded; kept on the account; usable only with an active paid plan |
| Monthly API credits (Max, Ultra, Team) | Not refundable; new credits stop; existing credits usable until they expire |
| Unused limit resets | Not guaranteed to be available after resubscribing |